Keyword matching keeps failing a support lead: angry customers rarely write the word "complaint", so his script misses them. He needs something to read the message, judge it, and hand back an answer his code can branch on.

Listeners in the email-agent demo (Anthropic's claude-agent-sdk-demos repository), which are event-driven TypeScript scripts, can call a subagent for this. `context.callAgent<T>(options)` sends a prompt to an agent and returns `Promise<T>`, a structured response. Its `SubagentOptions` take a `prompt` string and a `schema`, a JSON Schema with `type: "object"`, `properties` and an optional `required` array.

```typescript
const result = await context.callAgent<{ isComplaint: boolean }>({
  prompt: `Is this email a complaint?\n\n${email.body}`,
  schema: {
    type: "object",
    properties: { isComplaint: { type: "boolean" } },
    required: ["isComplaint"]
  }
});

if (result.isComplaint) await context.starEmail(email.messageId);
```

The handler reads a typed field instead of parsing free text.